**I'm new to all this. If I add the Tableau plugin to Claude, what does it have for workbooks?**

It has three workbook tools: list-workbooks, get-workbook and delete-workbook. Tools are the named operations that a plugin provides, and the Tableau plugin's listing in the Claude marketplace shows these three among its set.

The names follow a simple verb-and-object pattern. One tool lists workbooks, one gets a workbook and one deletes a workbook. The listing tool uses the plural "workbooks," and the other two use the singular "workbook." Tableau makes the plugin, and it also includes separate tools for views, such as list-views and get-view.